**Q: Does hcls-stack-check only work against a live AWS account?**

No, it accepts two kinds of input. The hcls-stack-check skill, part of the AWS Startups Solution Architecture plugin in the Claude marketplace, reads an AWS account's resource inventory, and its listing says that inventory can be either a live AWS Resource Explorer pull or a local export. From the inventory it reports two facts for each resource. One of those is whether the resource's service appears on AWS's published list of HIPAA Eligible Services. A local export therefore serves as an alternative to pulling from AWS Resource Explorer directly.